Instructions for a required add-on are published at https://lab.blender.org/mcp-server/#addon, and the Claude marketplace listing for the Blender plugin sends users to that address. The add-on is not optional, since the listing states that one is needed to use the MCP Server. The server concerned is Blender MCP, a natural language interface with Blender's Python API.